`/v1/organizations/plugin_marketplaces` is the Plugins API path for working with existing marketplaces in a Claude Enterprise organization. `GET` on that path finds a marketplace's ID. With the ID, `GET /v1/organizations/plugin_marketplaces/{marketplace_id}` looks the marketplace up, and `POST /v1/organizations/plugin_marketplaces/{marketplace_id}` sets the default installation setting (who can use a plugin) for its plugins. Creating a marketplace, connecting it to a repository, and deleting it all happen in claude.ai rather than through the API.